**I expected the MCP tunnel proxy to terminate TLS on its listener like any web server, but it listens on plain WebSocket. What's the certificate for, and which names does it need?**

For MCP tunnels on Claude Platform (research preview), the proxy does listen on plain WebSocket. TLS runs within that stream, which is called inner TLS, and it uses the server certificate. If you deploy Anthropic's Helm chart manually, you generate that certificate yourself.

Its subject alternative name (SAN) must include the wildcard `*.<tunnel-domain>`. Claude reaches each route at a subdomain such as `docs.<your-tunnel-domain>`. In an OpenSSL extension file, a line that covers both the domain and the wildcard is:

```
subjectAltName = DNS:${TUNNEL_DOMAIN},DNS:*.${TUNNEL_DOMAIN}
```